No exception, no log line: the live feed to a dental lab's case-routing worker simply ended mid-job, and the script exited as if the work were complete.

A stream closing early is a reason to reconnect in Anthropic's Python reference loop for Claude Managed Agents (Python 3.11+, `anthropic` 2.19.0+). Its connection code sits in `while True`, and both an early end and a retryable `APIError` fall through to a 1-second sleep:

```python
            except APIError as error:
                status = getattr(error, "status_code", None) or 500
                if 400 <= status < 500 and status not in (408, 409, 429):
                    raise
                print(f"Stream failed, reconnecting: {error}")
            await asyncio.sleep(1)
        for task in tasks.values():
            task.cancel()
```

Retryable means 408, 409, 429, any 5xx, a missing status, or status 200, which is what an error event inside the stream carries. Remaining 4xx errors are raised. Once the loop does finish, it cancels whatever prompts and tool runs are left in its `asyncio.TaskGroup`.